Rewriting the system prompt at turn ten of a conversation, then resending the history with its thinking blocks, can make the Claude API answer with a 400 error. This applies to models with preserved thinking, where an edit invalidates the thinking blocks that follow it. Editing an earlier message, modifying a tool definition or adding the web search tool carries the same risk. Appending a message is the way to introduce new tools or instructions without triggering the error.